A Claude Code self-hosted environment (public beta on Team and Enterprise plans, off by default) keeps repository checkouts, build artifacts, secrets and any files a session creates or modifies on the machines you provision. The conversation, meaning prompts, responses and tool results, goes to `api.anthropic.com`. Anthropic stores the session transcript so that you can resume the session from another supported surface. If sessions go through a self-hosted Agent Proxy (public beta, needs Claude Tag), what Anthropic receives can also include secrets those sessions send.